**Moving up from Defense Access**

Defense Access is the Cyber Verification Program (CVP) tier open to both organizations and individuals. A participant who holds it can apply for Red Team Access or Specialized Access only if it applied as a Claude Console organization or a Claude Enterprise organization. Defense Access stays in place while Anthropic reviews the new application. Organizations on the Team plan are limited to Defense Access and cannot go higher.